A couple signed trust papers years ago, and their planner suspects nothing was ever moved into the trust. A row-by-row look at existing accounts could miss that. In Anthropic's Claude for Financial Advisors plugin, the estate-and-tax-brief skill uses the `titling-compare` subagent, a helper that checks accounts against the estate plan. It returns three things: the comparison table, mismatches assigned to High, Medium or Low tiers, and the intended items with no matching account at all. That last list is how an unfunded trust shows up. The subagent categorizes but doesn't order items within a tier; ranking by dollar size and consequence happens in Step 6 of the skill. It also never states that a mismatch is legally deficient and never suggests a fix, which is the same boundary the skill has.